**Q: exported ANTHROPIC_API_KEY, copied a cURL snippet from the Claude docs, and the snippet never mentions that variable. What gives?**

A: You probably copied a sample built for CLI sign-in. Those cURL samples in the Claude Platform documentation get their bearer token by running an `ant` command inside the header:

```
Authorization: Bearer $(ant auth print-credentials --access-token)
```

To authenticate with your Developer API key, swap the command for the variable:

```
Authorization: Bearer $ANTHROPIC_API_KEY
```

Only the CLI sign-in style needs this edit, since cURL samples that send `x-api-key` already read `ANTHROPIC_API_KEY`. If your key is scoped to the organization instead of one workspace, the Claude API request also needs an `anthropic-workspace-id` header that names a workspace.